**Matching status line data to OpenTelemetry events**

OpenTelemetry events from Claude Code carry a `prompt.id` attribute, and a status line script can obtain the same value for the prompt being processed right now. It comes as a UUID in the stdin JSON under the key `prompt_id`. Until the user has entered something for the first time, there is no such key in the data.

```json
{ "prompt_id": "550e8400-e29b-41d4-a716-446655440000" }
```